**List tools and get tools compared in the Baremetrics plugin for Claude**

Every tool name in the Baremetrics plugin, which is listed in the Claude marketplace, begins with either `list_` or `get_`. A tool is a named operation that the plugin offers Claude. Of the plugin's 17 tools, seven start with `list_` and ten start with `get_`. The table sets the two kinds side by side by subject.

| Subject | List tools | Get tools |
|---|---|---|
| Account | none | `get_account` |
| Sources | `list_sources` | none |
| Metrics | none | `get_metrics_summary`, `get_metric`, `get_metric_customers`, `get_metric_plans` |
| Cohorts | none | `get_cohorts` |
| Customers | `list_customers`, `list_customer_events` | `get_customer` |
| Subscriptions | `list_subscriptions` | `get_subscription` |
| Plans | `list_plans` | `get_plan` |
| Charges | `list_charges` | `get_charge` |
| Events | `list_events` | none |

Three rows are evenly matched. Subscriptions, plans, and charges each have a list tool with a plural name and a get tool with a singular name, as in `list_charges` and `get_charge`. These paired tools are all read-only, so they give Claude a view of Baremetrics data without a way to alter it.

Customers follow the same naming with `list_customers` and `get_customer`, and they add a third tool, `list_customer_events`. Events have `list_events` and no get tool beside it, which is also the case for `list_sources`. The account, metrics, and cohorts rows run the other way, with get tools only.